A first-year physics teacher has her tenth-grade topic chosen but cannot decide what order the parts of the period should come in. Anthropic's `k12-lesson-plan-creation` skill, which builds standards-aligned lesson plans and is included with Claude for Teachers, sets that order in its science reference file in the GitHub repository anthropics/k12-teacher-skills.

For grades 9–12, the band centers on mathematical modeling, societal dimensions and sustained investigation. A lesson in this band runs through six phases: Launch Phenomenon → Investigation → Scientific Argumentation → Explanation/Modeling → Science-Society Connection → Formative Check. Her students would first meet an observable event and write an initial explanation. They would then investigate it, argue from evidence, write an explanation or build a model, and discuss a real-world implication. At the end they would return to what they wrote at the start.